`aws_region` sets the AWS region when you create a Python SDK client for Claude Platform on AWS. Other languages spell it differently: `awsRegion` in TypeScript and PHP, `AWSRegion` in Go, `.region()` in Java and Rust, and `AwsClientOptions.AwsRegion` in C#. Setting the `AWS_REGION` environment variable is the alternative. All AWS commercial regions are supported. In Python:

```python
from anthropic import AnthropicAWS

client = AnthropicAWS(aws_region="us-west-2")
```